**Fractions or pixels when Claude points at a region?**

When you design a prompt or tool in which a model such as claude-fable-5 specifies part of an image, choose absolute pixel positions over fractions between 0 and 1, and state in plain words that you want pixels. Normalized (0–1) coordinates are discouraged, and an explicit request for pixel coordinates is encouraged, by Anthropic's vision coordinates guide. One caution applies: those positions refer to the image as Claude saw it, after any automatic downscaling.